**Started the wrong build as an MCP task in Claude Code. How do I kill it?**

Run `/tasks`, select the task and press `x`. Asking Claude to stop it works too. Either way, Claude Code stops following that task for good and sends the MCP server a request to cancel it. That is a request, so the server may still complete the job. Check the connection before you stop anything: if the server is disconnected, reconnect it from `/mcp` first, because the cancel request needs that connection to go out. MCP tasks, the long jobs that a server runs itself, need Claude Code v2.1.304 or later.